Consider a forecast tool that needs a city and a number of days, and lets Claude either skip the unit or pick one of two temperature scales. With the beta tool runner in the Claude API's Ruby SDK, which executes tools automatically, those rules live in an `Anthropic::BaseModel` subclass. The mandatory fields use `required`, the skippable one uses `optional`, and every declaration carries a symbol, a type and `doc:` text. The two-value restriction comes from typing the field as `Anthropic::InputSchema::EnumOf["celsius", "fahrenheit"]`.

```ruby
class ForecastInput < Anthropic::BaseModel
  required :city, String, doc: "City to forecast"
  required :days, Integer, doc: "Number of days"
  optional :unit, Anthropic::InputSchema::EnumOf["celsius", "fahrenheit"],
           doc: "Scale for temperatures"
end
```